**Agents for getting GitHub pull requests ready to merge**

A team that wants help bringing its GitHub pull requests to a state where they are ready to merge can use three agents built for that purpose. They are named Claude Approvals, Code Review, and PR Steward. Taken together, these agents make up the set called Claude Ship.